Before launch, the developer of a library's reading-recommendation chatbot passes every file path from `claude-opus-5-6` straight to the disk, assuming that requests arrive already checked and that storage limits are enforced elsewhere.

That assumption is wrong for the Claude API memory tool. It operates client-side: Claude requests file operations and the application runs each one, so security safeguards for memory storage are the developer's responsibility. A malicious path such as `/memories/../../secrets.env` can reach files outside the memory directory, and the handler must validate every path in every command. Safeguards to consider include confirming that paths start with `/memories`, resolving them to canonical form (in Python, `pathlib.Path.resolve()` and `relative_to()`), and watching for `../` or URL-encoded `%2e%2e%2f`. Capping file sizes and periodically deleting long-unused memory files also fall to the application.